No execution of a custom tool goes unreported in a C# client of Claude Managed Agents (beta). Normal output is returned as text, not flagged as an error. A null or empty string becomes the placeholder "(no output)". An exception becomes a failure message flagged as an error, and the agent reads that message. In each case a `BetaManagedAgentsTextBlock` carries the text inside a `BetaManagedAgentsUserCustomToolResultEventParams`, with `IsError` as the flag. Below, `text` and `failed` come from your `try`/`catch` around the tool.

```csharp
var reply = new BetaManagedAgentsUserCustomToolResultEventParams
{
    CustomToolUseID = call.ID,
    Content = [new BetaManagedAgentsTextBlock { Text = string.IsNullOrEmpty(text) ? "(no output)" : text }],
    IsError = failed,
};
await client.Beta.Sessions.Events.Send(session.ID, new() { Events = [reply] });
```